Only three choices were valid for depth when listing Claude Managed Agents memories under the beta header introduced on July 2, 2026: send `depth` as `0`, send it as `1`, or omit it. Anything else drew a `400` error from `GET /v1/memory_stores/{memory_store_id}/memories`. A trailing `/` also became mandatory on `path_prefix`, which switched from substring matching to matching whole path segments. Both rules came with `agent-memory-2026-07-22`.